# Incident review: the evaluation results nobody could download

**Background.** An evaluation team ran its test cases through the Message Batches API, which processes many Messages requests asynchronously. The batch had a `created_at` time on March 1 and an `ended_at` time on March 2.

**What happened.** An analyst tried to fetch the results on March 31 and could not. She had counted 29 days from the end of processing. The 29-day availability period actually starts at `created_at`, so it had run out on March 30. Once the period passes, batch results can no longer be downloaded.

**Contributing factor: slow processing.** The team had expected a quick finish. Many batches do complete early, but processing might take as long as 24 hours, depending on the batch's size, current demand and the team's request volume. A batch can also expire before completing within those 24 hours.

**Contributing factor: wrong Workspace.** An earlier download attempt came from a script making API requests in a different Workspace. A batch and its results stay isolated in the Workspace that created them. Access is limited to API requests in that Workspace and to users permitted to view Workspace batches in the Console. Console downloads of results can also be turned off, either for the whole organization or for one workspace.

**Changes adopted.**
- The download deadline is now computed from `created_at`.
- The retrieval script runs in the Workspace where the batch was created.
- The script reads the `result` field of every request, which shows `succeeded`, `errored`, `canceled` or `expired`, and logs the extra error information supplied with `errored` results. Requests are processed independently, with no data leaking between them, so one failure leaves the rest unaffected.